**Setting approval rules for the write tool of a Bedrock agent**

To decide whether calls to the `write` tool are auto-approved or need confirmation, a Terraform configuration for a Managed Agents agent on Amazon Bedrock can draw on three optional nested attributes. They are named `always_allow`, `always_ask` and `auto`, and no inner fields are documented for any of the three. In the Anthropic Terraform provider they sit under `tools.agent_toolset_20260401.configs.write.permission_policy` in the `anthropic_beta_bedrock_agent` resource.